`customer-zdr-eligibility` is a subcommand of the `claude-api` Agent Skill that writes code to check which end customers are eligible for zero data retention (ZDR). It requires the latest version of Claude Code. Three conditions make it unavailable: Claude Code running through a cloud platform, Claude Code running through a Claude apps gateway, or telemetry being off.

```text
/claude-api customer-zdr-eligibility
```